**Q: Checking something: the enterprise-devops manifest in the plugin-structure skill lists commands and agents but never mentions skills, even though the plugin ships some. True?**

True. In the advanced example of the plugin-structure skill (plugin-dev plugin, Anthropic's anthropics/claude-plugins-official repository), `plugin.json` has no `skills` field. The sample Claude Code plugin still contains three skills, each in its own directory under `skills/`: kubernetes-ops, terraform-iac and ci-cd-pipelines. All three have a `SKILL.md` file and a `references/` folder. The extra folders vary. kubernetes-ops adds `examples/` (such as basic-deployment.yaml) and `scripts/` (such as health-check.sh), terraform-iac adds `examples/` with a `module-template/` folder, and ci-cd-pipelines has only `SKILL.md` and `references/`.